To stop an overly expensive query from getting through, a proxy estimates the cost of each one and turns away those that cost too much. The queries it checks come from Claude and are aimed at read replicas, since no model was able to reach a data-writing system when the bank's Claude case study was written. The proxy was built and open-sourced by Capitec, the South African bank that runs this arrangement.